**Fixed toolbox of twelve tools, but Claude should gain and lose some as the session goes on. How, without breaking its thinking?**

Declare all twelve on the first request and mark the ones to offer later with `defer_loading: true`, leaving at least one not deferred. When a tool should appear, append a system message that names it in a `tool_addition` block:

```json
{
  "role": "system",
  "content": [
    {
      "type": "tool_addition",
      "tool": { "type": "tool_reference", "name": "search_tickets" }
    }
  ]
}
```

To take a tool away, name it in a `tool_removal` block of a system message. The `tools` array never changes, so preserved thinking stays valid. Either beta header works here: `inline-tools-2026-09-15` or `mid-conversation-tool-changes-2026-07-01`. Check which of them your platform takes.